The cold-start-interview skill of Anthropic's legal-clinic plugin (claude-for-legal repository) supports pause and resume. When the supervising attorney says "pause" or "stop," Claude writes a partial configuration to `~/.claude/plugins/config/claude-for-legal/legal-clinic/CLAUDE.md` with this comment at the top:

```
<!-- SETUP PAUSED AT: [section name] — run /legal-clinic:cold-start-interview to resume -->
```

Unanswered fields get `[PENDING]` markers, which are distinct from `[PLACEHOLDER]`. Running `/legal-clinic:cold-start-interview` again brings an offer to pick up where setup stopped or start over, and questions already answered are not re-asked.